**Q: I lead a team where some people remember to run security checks and others never do. Can Claude Code make this uniform?**

The Claude Code security review GitHub action addresses that. The `/security-review` command is an on-demand check, so it depends on a developer choosing to run it. The GitHub action, once installed and configured, triggers on its own whenever a new pull request is opened and leaves inline comments with concerns and recommended fixes. The result is one consistent security review process for the entire team, with code checked for vulnerabilities before it is merged. Your manual code reviews should continue too, because the automated review complements them and does not replace them.